Cache diagnostics, used through `/v1/messages` with the `diagnostics` object on Claude Platform, is eligible for zero data retention (ZDR) on a qualified basis, and restrictions apply to Covered Models. It is not HIPAA eligible. For this feature, Anthropic does not store the raw text of prompts or of Claude's outputs. A fingerprint made of cryptographic hashes and token-count estimates is retained briefly so the next request can be compared.